**A colleague says upgrading to a newer web search version changes nothing about data retention. True?**

Not true by default. The Claude API's web search tool is eligible for Zero Data Retention (ZDR), with restrictions that apply to Covered Models. The exception concerns `web_search_20260209` and later versions: by default they are not eligible for Legacy ZDR, EFS ZDR or HIPAA readiness. The reason is that they use dynamic filtering, in which Claude writes and runs code to filter search results before they reach the context window. You turn dynamic filtering off by setting `"allowed_callers": ["direct"]` on the tool:

```json
{
  "type": "web_search_20260318",
  "name": "web_search",
  "allowed_callers": ["direct"]
}
```